Managed settings in Claude Code let administrators deliver the `env` block across a fleet of machines. That block can carry `CLAUDE_CODE_PROCESS_WRAPPER`, the variable that starts Claude Code's own processes through a corporate launcher on v2.1.208 or later. Windows machines ignore the variable, run every process unwrapped and keep working, with only a warning in the debug log. A running background service and open `claude` sessions read the variable once at startup, so they keep launching unwrapped processes until restarted.